An epidemiologist joining a two-arm trial wants the protocol to say how the arms will be compared at the start, before anyone receives treatment. Section 9.4.5, Baseline Descriptive Statistics, of the FDA clinical protocol template in Anthropic's anthropics/healthcare clinical-trial-protocol skill is the place for that plan.

The template says intervention groups should be compared on baseline characteristics, including demographics and laboratory measurements, using descriptive statistics. The protocol should discuss the planned baseline descriptive statistics and indicate whether inferential statistics will be used. Section 9.4.5 is filled in if applicable and otherwise marked not-applicable; the template wants every heading kept in the protocol even when it does not apply. Because her trial has two groups, she lists the demographic and laboratory variables, describes how they will be summarized, and states whether inferential statistics are planned.